**Sent back tool results, and Claude had fewer web searches left than my cap. Expected?**

*My agent mixes Claude's web search tool with my own tools on the Messages API. `max_uses` is 5 on every call, yet the follow-up call hit the limit after two searches.*

That fits how the limit works: `max_uses` counts per turn, and one turn can cover several requests. A request continues the existing turn in two situations: when it resumes after `pause_turn`, and when its last message holds nothing but `tool_result` blocks. Your follow-up matches the second, so three earlier searches would leave two.

Searches that Claude ran in earlier requests from code execution, through dynamic filtering, are the exception and don't count. Resuming with a resumption token (Resumable Messages, in beta) also differs, because `max_uses` then applies per request.